**Which Service name to query for the server's IP address**

Two names are possible for the server's Service in a Kubernetes install of self-hosted Claude Managed Agents. A server values file with `earlierNames: true` produces `cma-onprem`, while a new install uses `cma-server`. The choice matters when you select `egress.mode: closed`, since those sandboxes can't resolve names and `cma-values.yaml` has to carry the server's IP address.

The server must already be installed before you look the address up. For a new install's names, run:

```bash
kubectl -n cma-server get svc cma-server -o jsonpath='{.spec.clusterIP}'
```

With earlier names, put `cma-onprem` after `svc`, and repeat it in the `name` field under `closed.hosts`.